**Q: Suppose the orchestrator in `/math-proof:siege` has a hunch about the problem. Can it slip a tip into the judge's instructions, or a nudge to hurry up?**

No. The math-proof plugin's siege skill tells the orchestrating Claude session to send the judge's instructions, called briefs, and the worker prompts verbatim. Its only substitutions are DIR, which stands for the run directory's absolute path, and the other bracketed slots, such as {Q} for a query file's stem. The skill forbids adding encouragement, hints, opinions about the problem, deadlines or summaries of results to any brief or prompt. A hunch would count as a hint or an opinion, and a nudge to hurry as encouragement or a deadline, so both are ruled out.